**A Python function for the click handler**

*Could someone show working code for starting Sign in with Claude (beta)? I learn best from an example.*

This function uses `secrets` for the random values and `authlib` for the Proof Key for Code Exchange (PKCE) challenge:

```python
import secrets
from urllib.parse import urlencode
from authlib.oauth2.rfc7636 import create_s256_code_challenge

AUTH = "https://auth.claude.com"
CLIENT_ID = "clid_01ABcDeFgHiJkLmNoPqRsTuV"
REDIRECT_URI = "https://app.example.com/claude/callback"

def authorization_request() -> dict:
    state = secrets.token_urlsafe(32)
    nonce = secrets.token_urlsafe(32)
    code_verifier = secrets.token_urlsafe(64)
    code_challenge = create_s256_code_challenge(code_verifier)
    query = urlencode({
        "response_type": "code",
        "client_id": CLIENT_ID,
        "redirect_uri": REDIRECT_URI,
        "scope": "openid email",
        "state": state,
        "nonce": nonce,
        "code_challenge": code_challenge,
        "code_challenge_method": "S256",
    })
    return {
        "state": state,
        "nonce": nonce,
        "code_verifier": code_verifier,
        "authorize_url": f"{AUTH}/oauth/authorize?{query}",
    }
```

Substitute your own client ID and redirect URI. Call the function on each click, store the returned values in the user's session, and answer with a 302 to `authorize_url`. The verifier is returned for storage and stays out of the query.